Halfway through a migration, Aisha sees that one agent listed at the bottom of Claude Code is working on the wrong folder. Two other rows belong to work that finished earlier. She wants to halt the stray agent and tidy away the old rows without quitting her session.

One key does both. The `footer:close` action, in the `Footer` keybinding context for footer indicator navigation, is bound to `x` by default. Its effect depends on the state of the selected item. If the selected agent or workflow is running, `x` stops it. If it is no longer running, `x` dismisses its row.

Aisha moves to the stray agent with `footer:up` (Up or Ctrl+P) or `footer:down` (Down or Ctrl+N) and presses `x`. She then selects each finished row and presses `x` again, checking first, because the same key stops anything still running.